`ANTHROPIC_MODEL`, `MAX_TOKENS` and `MAX_TOOL_TURNS` are the three constants of the `MCPClient` class in the Ruby Model Context Protocol (MCP) client tutorial:

```ruby
ANTHROPIC_MODEL = "claude-haiku-5-5"
MAX_TOKENS = 10000
MAX_TOOL_TURNS = 10
```

The first names the Claude model, and the last caps the rounds of tool use per query. `MAX_TOKENS` is deliberately generous: `claude-haiku-5-5` thinks adaptively unless told otherwise, and the `max_tokens` parameter limits thinking and the reply combined, so the value must cover both.